**`HookJSONOutput` (Claude Agent SDK, Python)**

`HookJSONOutput` is the union type for the values that hook callbacks return in the `claude-agent-sdk` package. It has two members, `AsyncHookJSONOutput` and `SyncHookJSONOutput`. The synchronous member groups its keys into control fields (`continue_`, `suppressOutput`, `stopReason`), decision fields (`decision`, `systemMessage`, `reason`) and an optional `hookSpecificOutput` that carries output particular to one hook event.

```python
HookJSONOutput = AsyncHookJSONOutput | SyncHookJSONOutput
```